**Help desk reply: "Why do I sign in separately, and why did my export fail at noon?"**

*A member of a Claude Enterprise organization wrote in about an internal MCP server that Claude reaches through an MCP tunnel. The IT team's answer follows.*

Thanks for the report. Both things you noticed come from how MCP tunnels work in Claude Enterprise.

**The sign-in prompt.** You asked why we can't connect the server for everyone automatically. The feature for that is auto-connect with Enterprise Managed Auth, and it doesn't work through a tunnel. Every member therefore completes a personal OAuth sign-in to the MCP server.

**The failed export.** Our side of the tunnel runs a tunnel client, which connects to the tunnel and receives its requests. Its connections close from time to time as a matter of routine, and this can happen at any hour, including the middle of a working day. A tool call that is in progress at that moment can fail. You or Claude must then send the failed call again.

**Why exports fail more than lookups.** A long call is at greater risk of interruption than a short one. There is also a hard ceiling: under the size and timeout limits for connectors, a tool call may run for 240 seconds at most, which is four minutes. An export that needs five minutes doesn't fit in one call, however steady the connection is.

**What we are doing.** We have asked the server's developers for two things: keep each export call within 240 seconds, and make long-running tools safe to call more than once, so that resending a failed call does no harm.